New contributors to Mei's open-source project keep forgetting what to type after her `/convert` skill in Claude Code. She has been pinning a reminder in the team chat: file first, then output format.

Two fields in the skill's `SKILL.md` frontmatter replace the reminder. `argument-hint` shows a hint during autocomplete about the expected arguments, such as `[issue-number]` or `[filename] [format]`. `arguments` declares named positional arguments for `$name` substitution in the skill content. It accepts a space-separated string or a YAML list, and the names map to argument positions in order.

```yaml
---
name: convert
argument-hint: "[filename] [format]"
arguments: filename format
---

Convert $filename to $format.
```

Here the first argument fills `$filename` and the second fills `$format`. Both fields work in Claude Code, but a claude.ai skill upload fails if the frontmatter includes them.